**Serving a big dataset to an MCP App without crossing the size threshold**

Returning everything upfront can break an MCP App (a widget shown with a Model Context Protocol tool call) in claude.ai and Claude Desktop. Past roughly 150,000 characters, with Claude's code execution sandbox active, the app gets only a file pointer and fails to render. A leaner design sends a summary or page one at the start, with further pages arriving when the user asks for them, which is pagination. Details can also be fetched on demand while the user explores, using app-initiated tool calls from inside the widget.